A nursing student paid for his Claude subscription through an app, and he now wants to know which rules cover paying for it and managing it. He has been searching old emails for an answer and asking classmates, who each remember something different.

The place to look is Anthropic's Consumer Terms of Service. The update to those terms that took effect on May 1, 2024 addressed his case: it clarified how users can pay for and manage a subscription to Anthropic's consumer services, such as Claude Pro, if they purchased that subscription via an app. The condition matters, since the clarification Anthropic highlighted concerned subscriptions bought through an app. Anthropic's announcement described the change only at a high level and encouraged users to read the updated terms in full, so the student should open the Consumer Terms of Service and read the payment and subscription management wording there.